Lucía publishes a Claude Code plugin that her agency's designers turn on from their claude.ai accounts. She wants to know whether the range she tested is still enforced for them. Her dependency entry reads:

```json
{ "name": "secrets-vault", "version": "~2.1.0", "marketplace": "your-marketplace" }
```

Claude Code loads her plugin as `<name>@synced`, with no marketplace. For that copy, an entry naming a marketplace can be met in two ways, and the `version` range is checked in both.

If a designer installed `secrets-vault` from `your-marketplace` and enabled it, Claude Code checks `~2.1.0` against the installed copy's version. If the designer instead enabled a claude.ai plugin of the same name, Claude Code checks the range against that plugin's `version`.

There is one exception for Lucía to plan around: a claude.ai plugin that states no `version` passes the check.